`<project>-ws-<session-id>` is the naming pattern for session volumes in self-hosted Claude Managed Agents on Docker Compose. When Docker's disk is full, list volumes with `docker system df -v` and choose one whose session you no longer need. Locate that session's container, then stop it with `docker stop`, which also removes it. Stop any session that is filling the disk the same way. Finally, remove the volume, which deletes its files permanently:

```bash
docker system df -v
docker ps --filter label=cma-server.session=<session-id>
docker volume rm <volume-name>
```